To curate an agent's memory with an Opus or Fable model, pass a supported ID when creating the dream, a research preview job in Claude Managed Agents. This Python SDK call uses Claude Opus 5.6:

```python
dream = client.beta.dreams.create(
    inputs=[
        {"type": "memory_store", "memory_store_id": store_id},
        {"type": "sessions", "session_ids": [session_a, session_b]},
    ],
    model="claude-opus-5-6",
    instructions="Focus on coding-style preferences; ignore one-off debugging notes.",
)
```

Four other Opus versions qualify: Claude Opus 5.5, 5, 4.8 and 4.7. In the Fable family, the choices are Claude Fable 5.2, Claude Fable 5.1 and Claude Fable 5.